Wholesale replacement is how Claude Managed Agents treats `tools`, `mcp_servers` and `skills` when an agent is updated with `POST /v1/agents/{id}`. The array in the request becomes the agent's whole list for that field; it is not merged with or appended to the stored array. To give an agent one more tool, the request's `tools` array must therefore contain the existing tools plus the new one. Omitting the field entirely keeps the stored list unchanged.